Deleting old turns by hand is unnecessary after the Claude Messages API has summarized a conversation. The Python client keeps growing its list as usual:

```python
messages.append({"role": "assistant", "content": response.content})
```

If that content includes the block carrying the summary, the following request has everything ahead of it removed automatically by the API. That block is the `compaction` block, produced by threshold compaction, a beta feature.